**Is there a way to have Claude search all our company tools at once? We're spread across Slack, Microsoft 365 and a few other things.**

Yes, the feature is called enterprise search. It adds a pre-configured project named "Ask Your Org" to the Claude sidebar, built for looking across your organization's knowledge sources, such as Slack, Microsoft 365 and more, from a single place. The project comes with search instructions that Anthropic maintains and a guided flow for connecting your work apps. Enterprise search is offered to users on Claude for Work, meaning the Team and Enterprise plans, so confirm that your account is on one of those two.